On a harbor tugboat company's dispatch screen, updates from a Claude agent sometimes appear twice after the Wi-Fi drops. Dispatchers also want to redirect the agent mid-task, and the manager asks what it has been doing all week.

The first two issues belong to the Claude Managed Agents event stream, which carries multiple event types. Working with it involves stream-first ordering, reconnect and dedupe handling (reconnecting after a drop and discarding events already seen), and steering patterns for guiding the agent. The developer adds dedupe handling to the reconnect code and uses a steering pattern for the redirects. The manager's question falls under a separate area, observability, through which Claude Managed Agents exposes logging, tracing and usage telemetry.